**Coding assistant built on Claude: promptable or not?**

Promptable, and a typical example of that category on Claude Platform. An offering counts as promptable when end customers can tell Claude what to do in their own words and can also get back whatever they ask for. A coding assistant meets both conditions: people ask for anything, and they receive the code that Claude writes. Adding your own system prompt doesn't change the result, because users still type their own requests.

The label matters if you offer those customers Enterprise Frontier Safeguards (EFS) or, on certain models, zero data retention (ZDR). End customers have something close to general API access to Claude, so each of them must be eligible when you first serve them with EFS, and the same rule applies to ZDR.